A reporter on a regional business desk is drafting a piece about AI at work. His editor sends the draft back with one note: too many predictions, and nothing about what people are doing with AI today. He needs a measure of real use.

The Anthropic Economic Index fits that request because of what it measures: how AI is actually being used in the economy. Its data can be explored by occupation, by task, and by place, so a question about who uses AI and for what is one the index is built to address.

The reporter has two ways to reach it. He can explore the index by asking Claude questions through the Anthropic Economic Index connector, found in claude.ai, or he can get the full datasets, which are freely available on Anthropic's website.